**Where is the Helm chart for Claude Platform MCP tunnels hosted, and do the Helm steps differ if I provision credentials manually?**

The chart for this research preview feature is published in an OCI registry at `oci://us-docker.pkg.dev/anthropic-public-registry/charts/mcp-tunnel`. The three Helm commands are identical with or without programmatic access; what changes is the content of `values.yaml` and the preparation beforehand. Export the defaults, edit them, render the manifests for review, then install, pinning `--version 2.1.0` every time:

```bash
helm show values \
  oci://us-docker.pkg.dev/anthropic-public-registry/charts/mcp-tunnel \
  --version 2.1.0 > values.yaml

helm template mcp-tunnel \
  oci://us-docker.pkg.dev/anthropic-public-registry/charts/mcp-tunnel \
  --version 2.1.0 \
  -n mcp-tunnel \
  -f values.yaml > rendered.yaml

helm install mcp-tunnel \
  oci://us-docker.pkg.dev/anthropic-public-registry/charts/mcp-tunnel \
  --version 2.1.0 \
  --namespace mcp-tunnel --create-namespace \
  -f values.yaml
```